AGENTS.md support in Claude Code means that, in a project lacking a CLAUDE.md file, Claude Code takes the project's instructions from AGENTS.md. Anthropic states two consequences. First, a team that keeps one instructions file for several coding tools doesn't need a second copy of it. Second, when someone opens the project for the first time, there is nothing to set up.